**From a full metrics report to a short channel post**

A team channel may need only the highlights of a weekly metrics report and the figures that changed significantly. After the full summary is done, one more request can shrink it to a few bullet points and have it posted straight to a Slack channel such as #product-weekly. Both steps, the reformatting and the posting, are handled by Claude in Chrome, the browser extension open to paid plan users, within the conversation that produced the summary.